New hires at a company making a chess-training app get a one-page cheat sheet on each service in the stack. The developer drafting the entry for the multi-agent opening analyzer has a standard "data handling" row to fill, and starts making separate lines for agents, sessions and per-agent threads.

One line is enough for HIPAA. Claude Managed Agents (beta) is not eligible for HIPAA, and that status applies to all of its sub-features. Session threads, the per-agent threads of a multiagent session, are among them. The data-handling status applies to these endpoints:

- `/v1/agents`
- `/v1/sessions`
- `/v1/environments`

The same row can record zero data retention (ZDR): not eligible, except for self-hosted Managed Agents under Legacy ZDR. That self-hosted exception concerns ZDR only and doesn't alter the HIPAA entry.